**Where to set the breakpoint for a toolset's definition**

Caching the definitions behind computer use or browser use calls for a breakpoint positioned after the whole toolset. The Claude API loads a toolset's members together as a single definition, which is why a per-member `configs` entry cannot hold the marker. The valid location is the toolset entry in the `tools` array, where the request includes this JSON field:

```json
"cache_control": { "type": "ephemeral" }
```

An `mcp_toolset` follows the same placement rule, with `cache_control` set on the entry itself.